Benchmark results for programmatic tool calling, the Claude API feature in which Claude calls tools from code in a code execution container, come from agentic search. On BrowseComp and DeepSearchQA, which test multistep web research and complex information retrieval, adding it on top of basic search tools improved performance by an average of 11 percent while consuming 24 percent fewer input tokens.